How long will an agent stay connected to an OAuth-protected MCP server in Claude Managed Agents (beta)? With nothing but an access token stored in the vault (Anthropic's managed credential store), access lasts until the token's expiry and then ends. To keep it going, Anthropic has to renew the token ahead of that moment, which it does by posting a `refresh_token` grant to the credential's `token_endpoint`. Both the endpoint and the refresh token live in the `refresh` block of the `mcp_oauth` credential, so including that block is what turns renewal on.